Residents ask a city's recycling helper which bin an item goes in. Each Claude API call carries the full sorting guide followed by the resident's question. The developer turned on prompt caching by marking the final block, yet calls keep writing to the cache and never read from it.

```json
{"type": "text", "text": "<sorting guide>"},
{"type": "text", "text": "Where do pizza boxes go?", "cache_control": {"type": "ephemeral"}}
```

A `cache_control` marker sets a breakpoint, and the cache key is derived from the exact prompt bytes up to that point. With the breakpoint at the very end, the key includes a question that differs every time. Each request therefore creates its own distinct entry, and nothing is ever read. Moving the marker to the end of the shared guide fixes it:

```json
{"type": "text", "text": "<sorting guide>", "cache_control": {"type": "ephemeral"}},
{"type": "text", "text": "Where do pizza boxes go?"}
```